**Checking context window usage and choosing a session ID (Python Agent SDK 0.1.52)**

A per-category view of context window usage became available to users of the Claude Agent SDK for Python in version 0.1.52, through a `ClaudeSDKClient` method named `get_context_usage()`. Applications that wanted to supply their own identifier for a session were also covered by that release, which gave `ClaudeAgentOptions` an option called `session_id`.

```python
ClaudeAgentOptions(session_id=custom_id)
```